**We just moved to Claude Platform on AWS. Where in the Claude Console do I give a teammate the Workspace Developer role?**

You don't do that on this platform. On Claude Platform on AWS, and also on Claude Models on Google Cloud (Anthropic managed), the cloud provider's identity and access management (IAM) controls who can call the API in a workspace. You assign neither members nor workspace roles, and that stays true inside the Claude Console.

Grant your teammate access through IAM instead. On AWS, IAM policies that name the workspace's Amazon Resource Name (ARN) grant or deny access to it. On Google Cloud, you grant IAM roles on the project, and each role applies to every workspace in that project.